**Our pipelines call the model with a long-lived key under a Defense Access grant. What has to change, and by when?**

The deadline is December 15, 2026, which Anthropic's Cyber Verification Program (CVP) calls the Cutoff Date. By then, a Defense Access customer must stop using downloaded, exported, or otherwise long-lived static credentials to access the model, and API keys are included in that ban. The replacement is short-lived credentials issued and managed by the native identity service of the deployment platform you use. This applies to all Approved Users and all workloads, on each platform through which you reach the model: Anthropic's first-party API and Console, Google Vertex, Amazon Bedrock, or Azure AI Foundry. On Bedrock, short-term API keys that expire within 12 hours or the session length, whichever is shorter, remain allowed.